Cross-surface availability is a limitation of custom Agent Skills, the Skills you write yourself to specialize Claude. A surface is a product where Skills run, such as claude.ai, the Claude API or Claude Code, and custom Skills do not sync between them. A Skill uploaded to claude.ai needs a separate upload to the API. One uploaded through the API is not available on claude.ai. Claude Code Skills live on the filesystem, apart from both. Upload and manage a Skill separately on each surface where you want it.